**Working folder for a brand skill in Claude Cowork**

The working folder is a single folder on your machine that holds the files Claude uses to build a brand skill, a reusable command such as /on-brand. Drag in the brand guidelines PDF, the voice and tone doc and the tokens JSON, then give Claude access to the folder in the Claude desktop app. Access runs both ways in Claude Cowork: Claude reads the brand files from the folder and writes the skill definition back to it.